**The agent gave me an answer, so the MCP server worked, didn't it?**

*My Claude Agent SDK script printed a sensible-looking list of GitHub issues, but the server status in the log was `failed`. Can I ignore that?*

Don't ignore it. Claude can fall back to its built-in tools when an MCP server is unavailable, so getting a result doesn't prove that the server's tools produced it. When the status is `failed` or `needs-auth`, check the error before you trust the output.

You can see the status in the `mcp_servers` list of the system init message. To verify that the server's tools were really used, log the content blocks in assistant messages whose name starts with `mcp__`, such as `mcp__github__list_issues` for a server configured as `github`.